What should a score mean when an eval case for a Claude app is a whole dialogue? It might reflect the last reply, each assistant reply taken separately, or the full path of the exchange. Scoring replies separately has a weakness: one that follows from a prior mistake can still pass, even though the conversation went wrong. Unless per-turn results are specifically requested, the method to use is therefore grading of the conversation outcome.